Microsoft Graph consent widens what the Claude for Outlook add-in's own tools can read. With it, the tools can read mail and calendar entries from anywhere in the user's own mailbox and calendar, and they can look up other people's free and busy times. Without it, they read the email or event the user has open. Content that Claude reads with a tool can appear in tool outputs sent to a custom OpenTelemetry collector.